`agent.message` is the event that carries assistant text on a Claude Managed Agents session event stream. By default it is buffered: the server emits it only after the model request that produced the text has finished. A client that listens only for this event therefore shows nothing while the model is writing and then receives the text all at once. Live previews are the opt-in feature that changes this experience, letting a client render the text incrementally during generation.